**When your own sandbox read paths don't take effect in Claude Code**

You add paths to `allowRead` in a file such as `~/.claude/settings.json`, yet Claude Code's sandbox doesn't apply them. One cause is a managed lock: if managed settings turn on `allowManagedReadPathsOnly`, the only `allowRead` paths that count are the ones listed in managed settings. To check, run `/status` or `claude doctor` and look for a line that begins `sandbox.filesystem.allowRead is ignored`. That line names the file whose entries are being skipped and says how many entries it holds.